**What makes a report workbook usable**

A usable spreadsheet has a frozen, bold header row, and it shows money as currency and rates as percentages instead of raw floating-point values. Changes against a comparison go in a column separate from the values themselves. Negatives are marked one consistent way, either parentheses or red. Every tab carries a footer row that says where the data came from and when it was pulled. These five conventions are the formatting rules that Claude is given for the XLSX workbook in the output template of report-builder, a skill in Anthropic's small-business plugin.